A film production scheduler has many seldom-used tools, such as one for booking a crane. To save context, the developer removes them from each request and adds them back when a keyword appears, which fails when a producer phrases things differently.

The Claude API's tool search tool, on Claude 4.5 and later models such as `claude-opus-5-6`, replaces this workaround. Next to a search entry like `tool_search_tool_bm25_20251119`, each rare tool is marked as deferred:

```json
{
  "name": "book_crane",
  "description": "Reserve a camera crane for a shoot day",
  "input_schema": {
    "type": "object",
    "properties": { "date": { "type": "string" } },
    "required": ["date"]
  },
  "defer_loading": true
}
```

The flag governs the context window only: Claude doesn't see `book_crane` until a search discovers it. The complete definition still goes in the `tools` array on every request, because the API needs it server-side to run the search and to expand `tool_reference` blocks, the pointers to discovered tools.